**How Claude Code handles failures and long waits**

A coding agent acts by issuing tool calls, and work that runs for a long time meets malformed calls, slow setup steps and exhausted limits. Claude Code versions 2.1.305 and 2.1.307 each adjusted how such situations end, according to Anthropic's changelog.

The first case is the unparseable tool call, one that Claude Code cannot read. Since 2.1.307, Claude Code retries the call up to twice, and only then ends the turn with an error.

Parallel work raises a different problem. A subagent is a helper agent that takes on part of a task, and several fork subagents can be launched together. Version 2.1.307 tells each fork which launch is its own. The changelog's claim is that forks are therefore much less likely to try to start each other's work; it does not say that the problem is eliminated.

Setup time is the third case. On a self-hosted runner, 2.1.307 put a default limit on checkout hooks: a hook is stopped after 30 minutes, and the session's setup fails. An operator whose hook needs more time raises `--checkout-hook-timeout-min` or sets it to `0`.

Usage limits are the fourth. Claude Code has an unattended retry mode, controlled by `CLAUDE_CODE_RETRY_WATCHDOG`. A usage limit is sometimes lifted before its reset, and version 2.1.305 added `CLAUDE_CODE_RETRY_WATCHDOG_USAGE_LIMIT_RECHECK_MS` so that the retry mode notices when that has happened.